"Proceed only if the check succeeds" is the kind of instruction that depends on honest evidence. In Claude Managed Agents (beta), the server can accept a tool result as proof that such a condition, posted in a `user.message` event, has been satisfied. When the result is untrue, the call may be allowed anyway. This caveat applies to tools configured with the `auto` permission policy, where the server evaluates each call before it runs.